**My Claude coding agent has to hand the user an exact code snippet halfway through a task. Can a progress update carry that?**

Don't rely on one for that. Progress updates are short notes between tool calls, and the text that your app receives for one is a summary of Claude's full note. When people need exact text partway through a task, such as code, give Claude a custom tool that sends a message.

The two approaches cover separate needs. Progress updates supply a status line on what Claude found and what comes next; they are shown through a beta Messages API setting (`thinking.display` set to `"updates"`, with the `thinking-display-updates-2026-08-18` beta) on supported models such as Claude Opus 5.5. The custom tool delivers wording that must be exact.